**Q: I just changed my MCP server and want a quick scripted check that it still works. Can I do that without opening a UI?**

Yes. Use the CLI client of the MCP Inspector, a tool for testing Model Context Protocol (MCP) servers, by passing `--cli`. One run does four things in order: it connects to the server, invokes the single request you name with `--method`, prints the result, and exits.

```bash
npx @modelcontextprotocol/inspector --cli node build/index.js --method tools/list
```

That run spawns `node build/index.js`, lists its tools and ends. Since every invocation handles one request and then finishes, the CLI suits CI pipelines, shell one-liners, and coding agents that need to verify a server change immediately.